**Q: I'd like Claude to catch up on what my group chat has been saying. How does the Claude Code iMessage plugin show it past conversations?**

Through the `chat_messages` tool, which reads the `chat.db` Messages database directly and has access to the full native history. It fetches recent history as conversation threads. Each thread is labelled **DM** or **Group** and lists its participants, followed by timestamped messages in oldest-first order, with 100 messages per chat by default. The `chat_guid` parameter sets the scope: leave it out and the assistant sees every allowlisted chat at once, or pass one to drill into that single conversation.